**Region-based spatial features in Pathology Explorer**

`density_{cell_type}_in_{region}` and `area_{region}` are spatial organization features of Owkin's Pathology Explorer, the AI agent available in Claude through the Owkin connector. The first gives the density of a specified cell type within a specified region, for each cell type. The second gives the area of that region in the slide. Three types of region are covered: tumor, tumor core and tumor core stroma.